For working with charts of Sisense data in a Claude chat, nine tools are available. Six carry "Widget" in their names: `createWidget`, `updateWidgetTitle`, `rebindWidgetQuery`, `updateWidgetSorting`, `updateWidgetStyle` and `updateWidgetDataOptions`. Three carry "Chart": `updateChartType`, `updateChartTrendForecast` and `updateChartMeasureTypes`. Together they form the widget and chart tools of Sisense MCP, a connector that leaves the widgets stored in Sisense unchanged.